Tomás, a backend engineer, wants Claude Code to run a side job on a different model from the one in his main conversation. He had planned to branch the current conversation for it and can't see where the branch would pick its model.

That branch is called a fork, a subagent that inherits the whole conversation. A fork always runs on the same model as its parent conversation, so it is the wrong tool here. A non-fork subagent starts with a fresh context, and its model follows the subagent model order, the rules by which Claude Code chooses a subagent's model. Its definition file can carry a `model` field:

```yaml
---
name: data-scientist
description: Data analysis expert for SQL queries, BigQuery operations, and data insights.
tools: Bash, Read, Write
model: sonnet
---
```

Tomás defines a custom subagent for this job and keeps forks for work that should stay on his current model.